**The evidence requirement for a PASS in Agent Skill evals**

A PASS in Agent Skill eval grading requires concrete evidence, and the grader gives no benefit of the doubt. Take an assertion, meaning a verifiable statement about the output, that says "includes a summary". If the output has a section titled "Summary" containing one vague sentence, the correct grade is FAIL. The label is there, but the substance isn't.